A saving of 43% against an old-model baseline shrank to roughly 40% in one measured Claude migration purely through a change in accounting. The first figure came from the token ledger kept by the eval harness. The second priced both configurations as the Claude API bills cached tokens, using exact counts taken from the cache breakpoints. Either comparison is fair so long as winner and baseline are costed the same way, and the choice of accounting is termed the billing basis.